**Smoke test for thinking budgets that every provider can run?**

*CI hits several clouds. One model, ideally.*

Claude Haiku 4.5 is the only candidate. It is the single model listed for extended thinking (`budget_tokens` on the Messages API) on the Claude API, both Amazon Bedrock offerings, Claude Platform on AWS, both Google Cloud offerings and both Microsoft Foundry hosting options, and it is marked available each time. The Claude API version in the Python SDK:

```python
client = anthropic.Anthropic()

response = client.messages.create(
    model="claude-haiku-4-5",
    max_tokens=16000,
    thinking={"type": "enabled", "budget_tokens": 1024},
    messages=[{"role": "user", "content": "Is 391 prime?"}],
)
```

The 1,024-token budget is the minimum and suits a short task. Leave Managed Agents out of the test matrix, because you can't set a budget there. Extended thinking remains a legacy feature.